**`served_version_pinned`**

`served_version_pinned` is a boolean on the Plugins API's Plugin object. It becomes true once the served version, the one claude.ai serves to members, has been pinned, either through the Update Plugin endpoint or in claude.ai. While it is false, a new version normally becomes the served version when it is stored. The Plugins API is provided to Claude Enterprise organizations only, and not to Claude Console organizations or those with HIPAA readiness enabled.